**A relative plugin path that never resolves**

An entry path like `./plugins/my-plugin` can be well formed and still be refused by Claude Code if there are no local plugin files for it to point at. Two remedies exist: re-add the marketplace from its git repository, or have the marketplace's author switch the entry to a different plugin source. The cause is a URL-based marketplace, one added through a direct link to `marketplace.json`, where Claude Code fetches only that file.